**Choosing a Claude model for high volume and low latency**

For workloads that send many requests or are sensitive to latency, Anthropic released a model tuned for that purpose on October 7, 2026, describing it as its most capable one for such work. The context window holds 1M tokens, output can reach 128k tokens, and adaptive thinking comes with the effort parameter. Availability spans Claude in Microsoft Foundry, Claude Models on Google Cloud (Google managed), Claude Platform on AWS, Claude in Amazon Bedrock, and the Claude API. The model is Claude Haiku 5.5, identified as `claude-haiku-5-5`.